An operations trainer is preparing a workshop on reviewing AI-generated work, and she wants two things: examples of good checking habits, and a figure for how many office workers verify what Claude gives them. Anthropic's Education Report "How people check Claude's work," published on Claude Academy, serves the first need but not the second.

For the report, Anthropic used Anthropic Interviewer to ask 129 Claude Academy participants about recent work with Claude, including how they vetted its quality and accuracy. Most respondents had used Claude daily for six months or longer, well above the general population. That makes the study useful for cataloging good practice, so the trainer can borrow the habits it describes. The report makes no prevalence claims beyond its sample, so she should present its percentages as describing those 129 participants only.